**Listing memory stores with AWS credentials**

An AWS access key ID, secret access key, session token, region and workspace ID are the inputs for listing memory stores through AWS. curl signs the call with SigV4 using the key pair, the session token goes in `x-amz-security-token`, and the workspace goes in `anthropic-workspace-id`:

```bash
curl https://aws-external-anthropic.$AWS_REGION.api.aws/v1/memory_stores \
    --aws-sigv4 "aws:amz:$AWS_REGION:aws-external-anthropic" \
    --user "$AWS_ACCESS_KEY_ID:$AWS_SECRET_ACCESS_KEY" \
    -H "x-amz-security-token: $AWS_SESSION_TOKEN" \
    -H "anthropic-workspace-id: $ANTHROPIC_AWS_WORKSPACE_ID" \
    -H 'anthropic-version: 2026-10-21' \
    -H 'anthropic-beta: agent-memory-2026-07-22'
```

This is the Claude Platform on AWS form of List Memory Stores (`GET /v1/memory_stores`), which is in beta.